**Identical Claude spans arriving twice**

*Now and then the exact same span from our Claude OpenTelemetry setup lands in our backend twice, and it inflates our token charts. Is our app sending requests twice?*

Not necessarily. Spans can arrive more than once, for example when a delivery is retried. First check whether your observability platform removes duplicates. If it doesn't, count each span once by its trace ID and span ID together, and sum tokens after that.

Don't deduplicate by span name. With both SDK tracing and API tracing on, a request has a CLIENT span from the Anthropic SDK and a SERVER span from the Claude API that share a name such as `anthropic.messages.create`, and those are two different spans.